Grace manages a university library's digital services and is considering a search tool that sends several AI workers after one question. She wants evidence that someone has run this design and found it more accurate. Anthropic's article "Building multi-agent systems: When and how to use them" points to the system that Anthropic's research team documented in "How we built our multi-agent research system." In it, a lead agent analyzes a query and spawns multiple subagents to investigate different facets in parallel. Each subagent searches independently and then returns distilled findings. Anthropic reported that multi-agent search has shown substantial accuracy improvements over single-agent approaches, because it allows exploration across larger information spaces. Grace should weigh this against the cost Anthropic also reports: typically 3 to 10 times more tokens for equivalent tasks.